# Worked example: a Docker Compose tunnel gains an HTTPS server with a private CA

A team runs the tunnel stack of a Claude Enterprise MCP tunnel with Docker Compose on two hosts. They want to serve a wiki MCP server at `wiki-mcp.example.corp`, port 8443. It uses HTTPS, and its certificate comes from the company's private certificate authority (CA), which is not in the proxy's image.

On Docker Compose a route touches two files. The mapping from name to internal URL goes under `routes` in `config/mcp-proxy.yaml`:

```yaml
routes:
  docs: http://docs-mcp.example.corp:8080
  wiki: https://wiki-mcp.example.corp:8443
```

The name is then listed under `servers` in `config/tunnel-client.yaml`:

```yaml
servers:
  - name: docs
  - name: wiki
```

The name `wiki` fits the rule of lowercase letters, digits, and hyphens, and the URL stops at the port because internal URLs take no path.

An `https://` route also needs a trust setting. Had the CA been public, or already added to the proxy's image, setting `upstream.tls.include_system_cas` to `true` would have been the change. This CA is neither, so the team uses `upstream.tls.ca_file`, which must name a bundle that holds the CA and is mounted in the proxy's container. Their `config/mcp-proxy.yaml` already has an `upstream` key with a bundle configured. They reuse that key, reading the dotted name as `ca_file` inside `tls` inside `upstream`. They add the new CA to the bundle without removing the CAs in it, since every route runs on the same proxy settings.

The team makes these edits on both hosts, because each host that runs the stack needs the route, and then applies the change to the running stack.